A media company tracks how many staff use Claude's connectors, and its chart dips in mid-November 2026. The figures come from Get Connector Usage in the Claude Enterprise Analytics API.

The session counting change announced on November 20, 2026 could lower `individual_auth_distinct_user_count` and `managed_auth_distinct_user_count`, because they left out some users of the chats that the change reached. A fix announced on November 23, 2026 includes most of those users for most organizations. The counts can now be higher, and can show a number where they were `null`.

The fix covers data for November 19, 2026 (UTC) and later, and it does not recount earlier days. The developer should pull those dates again to refresh stored values. Other counts from the connector, skill, and plugin usage endpoints can also be higher or lower because of the session change.